A cron job at a used-bookstore marketplace was meant to warn when the balance for its blurb-writing feature ran low. After the move to Claude Platform on AWS, the developer can't find a balance for it to check.

None exists, because Claude Platform on AWS offers no prepaid credits. Payment is in arrears only (postpaid): the service is used first and billed afterward. Anthropic converts usage to Claude Consumption Units (CCUs), priced at $0.01 USD each, and reports the quantity to AWS Marketplace every hour. Invoices are monthly. The metered amounts are pre-tax, and AWS Marketplace handles tax. The developer can retire the low-balance job and watch accumulating spend instead, using the real-time breakdown in the Claude Console, which is reached through the AWS Console.